Zero Trust, a security approach built on trusting nothing and verifying everything, has roots in 1994, and Anthropic's guide on Zero Trust for AI agents says that it gained real momentum after a run of high-profile breaches. Those breaches, according to the guide, exposed the limits of perimeter-based security. The result was that the industry was pushed to rethink its foundational assumptions.